`Root` is the Model Context Protocol (MCP) type that represents a root directory or file that the server can operate on. Its `uri` is required. The optional `name` is a human-readable identifier that may be useful for display or for referencing the root in other parts of the application, and `_meta` is optional too. `Root` is deprecated as of protocol version 2026-07-28.

```typescript
interface Root {
  uri: string;
  name?: string;
  _meta?: MetaObject;
}
```